During a trial of Claude Fable 5.2, a developer of a real-estate research agent notices that simple listing lookups fan out to several helper agents. The system prompt looks innocent, so she is puzzled about where the habit comes from.

These helpers are subagents, and lines telling the model to delegate to them can live in three places: system prompts, skills, and agent files. Before migrating to Claude Fable 5.2, she should read all three. A sentence written long ago to coax an earlier model into splitting up work may still sit in a skill nobody has opened lately.

Removal is conditional. If her testing shows Claude Fable 5.2 delegating too much, she deletes the lines she no longer needs. Reviewing them comes before rewriting the subagent tool's description. The check matters for spending too, since subagents can make up a large part of a session's cost.